Oren has several side projects going, including a recipe sorter and a journaling helper, and now he is starting the Claude Academy course "Building with the Claude API". He worries that in a month he won't remember which Anthropic API key belongs to what, so he has started keeping a sticky note.

The Name field in the Claude Console's Create key dialog handles this. Whatever he types there lets him identify the key later. For the course, the suggested name is 'Anthropic Course'. Oren reaches the field by opening the API keys page and clicking Create key. The fields in that dialog vary with organization and role, so he may not see every one.